An HR trainer generates a short explainer and is puzzled to hear background music under the narrator, since he never asked for any. According to the QuickDesign skill, which ships in the quickdesign plugin in the anthropics/claude-plugins-community repository, this is a known default of Seedance 2.0 Reference-to-Video (`seedance-2.0-r2v`): when a prompt contains quoted speech, the model layers a music track under the voiceover. The fix is one sentence added to the prompt:

```
No music score.
```

The trainer then wonders whether he should list the room sounds he still wants, such as keyboard clicks or distant chatter. The skill advises against enumerating ambient sounds to keep, because over-prescribing makes the audio feel scripted. The short instruction is left to stand on its own.